A new contractor joins a manufacturing company whose gateway admits only machines that prove their identity. IT hands her a certificate file, a private key file and a passphrase, and she has to get Claude Code to present them.

This arrangement is mutual Transport Layer Security (mTLS), or client certificate authentication, and Claude Code supports it through environment variables set before launch:

```bash
# Client certificate for authentication
export CLAUDE_CODE_CLIENT_CERT=/path/to/client-cert.pem

# Client private key
export CLAUDE_CODE_CLIENT_KEY=/path/to/client-key.pem

# Optional: Passphrase for encrypted private key
export CLAUDE_CODE_CLIENT_KEY_PASSPHRASE="your-passphrase"
```

`CLAUDE_CODE_CLIENT_CERT` holds the path to the certificate and `CLAUDE_CODE_CLIENT_KEY` the path to the private key. The third variable, `CLAUDE_CODE_CLIENT_KEY_PASSPHRASE`, is optional and serves an encrypted private key, which is what she has. A colleague with an unencrypted key would set only the first two.